**How to Implement One Batch of Tracked Changes**

These instructions follow the docx skill bundled with the resume-generator demo in anthropics/claude-agent-sdk-demos. They cover the preparation and the scripting that Claude performs for a batch, meaning a group of related edits made together.

**Prepare once.** Read the whole of `ooxml.md` (about 600 lines) and never set a range limit on the read. Concentrate on the parts titled "Document Library" and "Tracked Change Patterns". The Document library is a Python library for OOXML manipulation. Next, unpack the Word file into a directory:

```bash
python ooxml/scripts/unpack.py <file.docx> <dir>
```

Copy the RSID that this script suggests. It is the identifier to use for the tracked changes when the editing script is written.

**Repeat for every batch.**

1. Map text to XML. Grep `word/document.xml`, the main document contents, to check how the target text is divided among `<w:r>` elements, known as runs.
2. Do that grep immediately before writing the script. Line numbers change after each script run, so earlier results are out of date, and a fresh grep also confirms the text content.
3. Write the script. It finds nodes with `get_node`, implements the changes and then calls `doc.save()`.
4. Run the script.

**Keep the script short.** The skill's code style guidelines, marked important, apply to any code generated for DOCX operations. Code should be concise. Verbose variable names, redundant operations and unnecessary print statements are all to be avoided.